An engineering manager is paying for a large model to search raw files on every question and wonders whether a cheaper model could do nearly as well with better-prepared material.

The README of Anthropic's knowledge-wiki quickstart reports benchmark figures on this point. A small model answering from a knowledge wiki, the markdown distillation of the corpus that the quickstart builds once, answered within a point of a larger model that searched the raw documents with no wiki. It did so at about 1/15 of the price per answer. The small model also scored about 3 points better with the wiki than when it searched the documents itself.

The notebook's default models are Claude Haiku 5.5 for the agents that read and Claude Sonnet 5.5 for the lead agent and the raw-documents baseline. The notebook measures costs on the manager's own run.